**`clear_thinking_20251015` with message threads**

`clear_thinking_20251015` is the single context editing option that Claude message threads accept, and only when it is set to `keep: "all"`. Message threads are a Messages API beta, sent with the header `message-threads-2026-08-12`, that stores a conversation on the server for a short time. Any other `keep` value falls outside the exception, as does every other kind of context edit. A request that depends on one of those has to be sent without `thread`.